`anthropic.AsyncAnthropic()` creates the async client of the Anthropic Python SDK for the Claude API. Its counterpart, `anthropic.Anthropic()`, creates the synchronous client. Both classes live in the same `anthropic` module, so a single `import anthropic` line makes either one available, and the `Async` prefix is what tells the two names apart.

```python
import anthropic

client = anthropic.Anthropic()
async_client = anthropic.AsyncAnthropic()
```